Organizations need visibility and management capabilities so that employees can work productively with Claude, and Anthropic gave that as its reason for building new controls for admins of Claude business plans. Four were announced on August 20, 2025. They cover seats, spending, usage metrics and policy, and their names are self-serve seat management, granular spend controls, usage analytics and managed policy settings.